**Q: My Agent SDK app has a `canUseTool` callback, and `CLAUDE_CODE_EVEN_MORE_DANGEROUSLY_SKIP_PERMISSIONS` does nothing. Are the two related?**

They are. The variable (Claude Code v2.1.311 or later) drops the prompt for critical-path `rm` and `rmdir` commands in `bypassPermissions` mode, but it has no effect when something else handles permission prompts. These all count:

- a `--permission-prompt-tool` or an Agent SDK `canUseTool` callback, when `--permission-prompts none` isn't used
- a `PermissionRequest` hook, whatever its matcher
- a mod that handles that event

Remove the hook, mod, tool or callback, then restart `claude`. Once the variable works, commands like `rm -rf ~` can run without asking, so do this only in an isolated environment you can afford to lose.